**When a Claude Code hook has to look at files before deciding**

Some checks can't be settled by one model call, because the answer depends on reading a file, searching the code or using another tool first. Claude Code handles these by starting a subagent that investigates and then reports its decision, and the hook type that does so is `type: "agent"`. A `type: "prompt"` hook, by comparison, is limited to one LLM call. Production workflows should still favor command hooks, since the agent type is experimental and future releases may change how it behaves and how it is configured.